# Troubleshooting: something seems to be missing in unified Claude (Claude Enterprise)

These entries cover helpdesk reports after a Claude Enterprise organization adopts unified Claude, the experience that combines chat and Cowork. Settings are in Organization settings unless noted.

### "I don't see the new experience."
Ask the employee to refresh the Claude app before anything else. If nothing changes, check **Chat and Cowork unified** in two places: it has to be on for the organization and for the employee's role. Unified Claude isn't yet available at all for organizations using zero data retention for Claude Code, the HIPAA-ready configuration, or customer-managed encryption keys.

### "I can't find Cowork."
No fix is needed, because nothing is missing. Cowork is now part of every conversation and has no separate entry point. The employee asks for what they need, and Claude decides between a quick answer and a bigger task without being told which one it is. Quick questions still get quick answers.

### "Claude can't reach a website during a task."
Look at **Allow network egress**, under Capabilities > Code execution. It is off by default for Enterprise.

### "I can't pick the model I used before."
Check **Efficient mode** and your model allowlist. Look on the Models page or on the Models tab of the employee's role.

### "I can't add a local folder or MCP server."
This one is not resolved in Organization settings. Check your device policy for the Claude desktop app, which lives in your organization's device management tool.